A deployment tool was answered as running, and its job has now crashed. In the Claude Messages API, the application reports this outcome for the async tool call with one field on the `tool_result` block: `status`, set to `"failed"`. The `is_error` field stays out of that block entirely. If it's present next to `status`, even with the value `false`, the API refuses the request before calling Claude. The response is a 400 `invalid_request_error` containing `` `status` and `is_error` cannot be sent together ``.